The `Managed settings contain invalid entries, including PreToolUse/PermissionRequest hooks that are NOT loaded` block, which Claude Code prints on stderr in `-p` runs, is resolved according to where each entry came from. If you administer the managed source, fix or remove every entry listed. A line whose source reads `parent managed settings` points to an entry that the application launching Claude Code passed in as parent settings, so report it to that application's developer. In other cases, send the block to your administrator.